Two pipelines in one Claude Enterprise organization may publish plugins with different keys, and their changes can be told apart afterward. Uploads, deletions and setting changes sent through the Plugins API land on the Compliance API Activity Feed with the calling key's `apikey_` ID attached. Expect no entry for a request that left all fields and settings exactly as they were. The actor type that holds the key ID is `api_actor`.